# Review: a skill folder for a directory connector

A teammate proposes this folder for a `pdf` skill, which the team's MCP server will serve to Claude through the Skills extension. The server is a directory connector.

```text
pdf/SKILL.md
pdf/.DS_Store
pdf/samples.zip
pdf/scripts/fill.min.js
pdf/templates/tax form (new).md
pdf/templates/form.md
```

**Scope.** Anthropic scans skills from directory connectors, so the limits on scanned skills apply here. They would also apply to a custom connector in an Enterprise organization with security scanning turned on.

**`pdf/.DS_Store`: remove.** System files must be left out of a scanned skill.

**`pdf/samples.zip`: remove.** Archives aren't allowed in a scanned skill.

**`pdf/scripts/fill.min.js`: remove.** Minified code is excluded, and so is compiled code.

**`pdf/templates/tax form (new).md`: rename.** Paths in a scanned skill should use letters, digits, `.`, `-`, and `_`, and this name has spaces and parentheses. `pdf/templates/tax-form-new.md` fits the rule. Every path also has to stay within 400 bytes and 10 segments, and the skill's own folder counts as a segment. The paths above are well inside both bounds.

**File count and size: fine for now.** Any skill served this way, scanned or not, can have at most 512 files and 16 MiB. If the samples are added back as individual files, each counts toward both figures.

**Serving time: please measure.** The scan fetches the files listed for the skill from our server, and all of them together must come back in less than 55 seconds. That is a total for the skill and not an allowance per file. Time the full set again after the samples are unpacked.